# Code Review: One Prompt for Every Video Script

**Submitted code (Python).** The function builds the prompt text that a social media tool sends to Claude.

```python
def build_prompt(topic):
    return f"Write a video script about {topic}."
```

**Comment 1: the prompt ignores the kind of topic.** "Programming" and "surfing" both flow through the same sentence. A programming video wants definitions, examples and structured explanation, while a surfing video wants hooks and trendy language rather than technical definitions. One generic prompt for both yields mediocre output that suits neither style.

**Comment 2: use a routing workflow.** Have Claude categorize the topic first, then pick a prompt written for that category's tone and approach. Store each prompt as a template with a `[TOPIC]` placeholder:

```python
PROMPTS = {
    "Educational": (
        "Develop a clear, engaging script about [TOPIC] that transforms "
        "complex information into digestible insights using relatable "
        "examples and thought-provoking questions."
    ),
    "Entertainment": (
        "Write a high-energy, culturally-relevant script about [TOPIC] "
        "using trendy language and engaging hooks that balance "
        "entertainment value with insider insights."
    ),
}

def build_prompt(category, topic):
    return PROMPTS[category].replace("[TOPIC]", topic)
```

The `category` argument is the label that Claude returns from the categorization step. Only two categories are shown, and each further category needs an entry of its own.

**Comment 3: what the change buys.** Output quality improves because every category now has a prompt designed for its specific use case. The Educational template asks for digestible insights and relatable examples, and the Entertainment template asks for energy and insider insights, so the two topics from the first comment no longer receive the same instructions.